Lena, an indie app developer, tested her Claude Code plugin while working inside the plugin's own folder, and its template loaded. When she ran the same slash command from a client's project, the template could not be found.

The cause is her path. She had written `@./templates/foo.md`, and a path beginning with `./` resolves relative to the current directory, not to the plugin. The command-development reference in the plugin-dev plugin (anthropics/claude-plugins-official) says to always use `${CLAUDE_PLUGIN_ROOT}` for plugin-internal paths. That environment variable resolves to the absolute path of the plugin directory:

```markdown
# Good
@${CLAUDE_PLUGIN_ROOT}/templates/foo.md

# Bad
@./templates/foo.md  # Relative to current directory, not plugin
```

Lena rewrites the `@` file reference in the first form, so it points at the template inside the plugin.